**Making a coding agent wait for my OK**

*I'm demoing a coding agent on Claude Opus 5.6 and want to narrate each step, so nothing should run until I approve it. How do I set that up with the Python SDK?*

Set `always_ask` as the default permission policy of the agent toolset when you create the agent in Claude Managed Agents (beta):

```python
agent = client.beta.agents.create(
    name="Coding Assistant",
    model="claude-opus-5-6",
    tools=[
        {
            "type": "agent_toolset_20260401",
            "default_config": {
                "permission_policy": {"type": "always_ask"},
            },
        },
    ],
)
```

The policy in `default_config.permission_policy` applies to every tool in `agent_toolset_20260401`, so each of those calls waits for your approval. Setting it explicitly matters, because the agent toolset's API default is `always_allow`, which runs calls with no check. The `auto` policy wouldn't suit your demo, since it can run a call without approval.